**Clinical monitoring in Anthropic's clinical-trial-protocol skill**

The clinical-trial-protocol skill in Anthropic's GitHub repository anthropics/healthcare generates trial protocols for medical devices or drugs. Its Step 4 reference file, `04-protocol-operations.md`, tells Claude to write three neighboring parts of the protocol: Section 10.7 Clinical Monitoring at about 40 lines, Section 10.8 Quality Assurance and Quality Control at about 40 lines, and Section 10.9 Data Handling and Record Keeping at about 60 lines. According to the skill's README, the resulting protocols are preliminary only and require professional consultation.

Section 10.7 begins with a monitoring plan. Monitoring may be on-site, central, or both, and its intensity follows the level of risk, in line with the FDA guidance "Oversight of Clinical Investigations — A Risk-Based Approach to Monitoring".

Two visits mark the ends of the schedule. The site initiation visit happens before the first participant is enrolled, and the close-out visit follows the last participant's completion of the study. Between them come periodic visits, whose frequency depends on risk and enrollment rate. High-risk studies are visited monthly or quarterly, moderate-risk studies quarterly or semi-annually, and low-risk studies semi-annually or annually.

Each visit produces a monitoring visit report, which the monitor prepares and submits to the sponsor. The site receives the findings and responds to any issues, and corrective actions are followed up.

Central monitoring works remotely. It is a real-time review of data in the electronic case report form (eCRF) for quality, consistency and patterns. It concentrates on key data points and applies statistical methods to detect outliers, unusual patterns and potential fraud.